**Is there a notes file or something that an agent in Claude Managed Agents can update on Tuesday and read back on Friday, in a fresh session?**

What you're describing is a memory store. It is a collection of text documents, and the agent can both read from it and write to it, so information persists across sessions. A note that the agent writes in Tuesday's session can be read in Friday's.

Memory stores are also available when tool calls run in self-hosted sandboxes, meaning sandboxes on your own infrastructure. In that setup your worker moves the data: it downloads the memory store into the sandbox and syncs it back to the store.